**`AADSTS7000218` after the confirmation page**

`AADSTS7000218` can appear in the application logs of Claude Desktop on 3P with Microsoft Foundry after the browser has already shown the confirmation page of an Entra ID sign-in. In that situation it means that the redirect URI is registered under the **Web** platform on the app registration. Move the URI under **Mobile and desktop applications** to fix it.